**Q: We never have enough hours or pages for every part of a proposal. How does the grant-rfp-writer skill say to divide them up?**

Follow the points. The grant-rfp-writer skill in Anthropic's small-business plugin treats a solicitation's evaluation section as a published scoring rubric, and it says pages and effort should go to the most heavily weighted sections. Its reasoning is that writing the interesting section instead of the valuable one loses by a margin that reallocating the effort would have covered. In the skill's bad example, a writer produces eight polished pages on a management plan worth 10 points and two thin pages on past performance worth 30 points. The good example starts by listing the points for each scored section and assigns pages from there.